An HR analyst surveying a software department finds a puzzle. Developers say they lean on AI constantly, yet almost none report handing whole tasks over to it. He wonders whether the survey answers are unreliable.

Anthropic saw the same pattern in its internal studies, which its 2026 Agentic Coding Trends Report calls "the collaboration paradox." Engineers reported using AI in roughly 60% of their work and achieving significant productivity gains. They also reported being able to "fully delegate" only a small fraction of their tasks. The report says the apparent contradiction resolves once it is understood that effective AI collaboration requires active human participation. Heavy use and little full delegation can both be true, so the analyst's two findings need not conflict.